**Decision Guide: Does a Job Suit the Message Batches API?**

Anthropic's Message Batches API, announced on October 8, 2024, processes Claude queries asynchronously, so results arrive later rather than in real time. These questions help sort a workload that can wait.

**Is the request volume very large?** Anthropic lists enhanced throughput as a benefit. The API provides higher rate limits for much larger request volumes, and it does so without impacting a developer's standard API rate limits.

**Is it a big-data task?** Anthropic names dataset analysis, classification of large datasets and extensive model evaluations as large-scale jobs that the API handles without infrastructure concerns.

**Was the project set aside over cost?** Anthropic said batching makes possible large-scale processing that was previously less practical or cost-prohibitive. It pointed to analysis of entire corporate document repositories, which might involve millions of files, as work that the batching discount makes more economically viable.

**Which platform hosts Claude?** The answer decided what was available in 2024.

- *Anthropic API:* Anthropic's update of December 17, 2024 said the Message Batches API was Generally Available.
- *Amazon Bedrock:* customers could use batch inference at the October 8, 2024 launch, and the December 17 update said the same.
- *Google Cloud's Vertex AI:* batch processing for Claude was only "coming soon" in October. As of December 17, 2024, batch predictions were available in preview.